A paralegal who works under two attorneys is setting up a tool to follow regulators for the team. It asks who will use it day to day, and he worries that a wrong answer will lock features away.

This question belongs to Part 0 of the cold-start interview in the `regulatory-legal` plugin (anthropics/claude-for-legal). It offers three options:

1. Lawyer or legal professional: attorney, paralegal, or legal ops working under attorney oversight.
2. Non-lawyer with attorney access: founder, business lead, contracts manager, HR or procurement, with an in-house or outside attorney to consult.
3. Non-lawyer without regular attorney access, handling the matter alone.

As a paralegal under attorney oversight, he fits the first option. His worry is also answered, because the skill says the Part 0 questions "shape how the plugin works, not what it can do."